# Retrospective: three gaps in a hiring-wave script

When our company opened a new division, we added forty people to Claude Enterprise with a script that called the Admin API. The script's Enterprise Admin API key began with one scope (permission), `write:members`, which creates invites and changes member roles. These notes record what that choice missed.

## Gap 1: groups on invites

Each invite was supposed to place the new hire in a group. Assigning groups on an invite takes two scopes together, `write:members` and `write:rbac_groups`, and our key had only the first.

## Gap 2: the `managed` role

We planned to give some existing members the `managed` role through a role change and to invite others straight into it. Both routes need the same pair, `write:members` with `write:rbac_groups`. Adding the group scope closed this gap along with the first.

## Gap 3: checking the results

The final step was meant to list invites and group members. Our two write scopes didn't cover those read endpoints. On these keys, write and delete scopes exclude reading, with `write:ip_allowlist` as the sole exception. We added the matching read scopes.

The primary owner selected the final set:

```
write:members
write:rbac_groups
read:members
read:rbac_groups
```

## What we learned about groups

We had thought of the groups as the new division's own. A Claude Enterprise organization normally belongs to a parent organization, which can hold several linked organizations, and our new division was one of these. Groups belong to the parent, and every linked organization shares them. Since `write:rbac_groups` can rename and delete groups, a mistake in the script could have changed a group that the other divisions use.